Elena launched her coding session on a plane with no connection, landed, and tried to hand it off to her phone. Claude Code's Remote Control, which connects the Claude app to a session on her laptop, replied "Remote Control is disabled by your organization's policy". Her Owner insists the feature is enabled. Elena runs v2.1.270.

Her version makes the message ambiguous. Before Claude Code v2.1.281, that text also appeared when Claude Code hadn't loaded the organization's policy on the machine, for example after starting offline. An older install can therefore show "disabled" without any policy blocking her.

Later versions report that state separately as "Couldn't verify your organization's policy for remote control". It means Claude Code couldn't fetch the policy and has no saved copy, so Remote Control stays off until it can confirm the organization allows it.